**Q: In my chat app built on the Claude Agent SDK, people sometimes close Claude's question card and just type whatever they're thinking. How do I hand that text back when it doesn't match any of the questions?**

Use the optional `response` field. When Claude asks clarifying questions with the `AskUserQuestion` tool, the updated input your `canUseTool` callback returns can include `response`, a freeform reply the user typed instead of answering the structured questions.

Set it only in the situation you describe: your UI lets the user dismiss the card and write a general reply that doesn't answer any particular question. Claude then receives "The user responded: …" in place of the per-question answer list. Text typed for one specific question goes in `answers[question]` instead. Keep passing the original `questions` array through.